AI Fluency for K-12 Educators, a Claude Academy course, points out in its ethics lesson that a teacher's values already guide their teaching. Its advice is to connect those same values to AI. The connection is made through two decisions: what the teacher won't delegate, meaning hand over to AI, and what "useful" means in their practice. The lesson's exercise asks educators to put both decisions in their own words as written commitments.